A data scientist has been asked to judge whether the plans an AI system writes are any good, and she has no tooling for it and no idea where to begin. CodeRabbit faced the same gap. According to Anthropic's May 27, 2026 article, the company had a mature evaluation system for code review but nothing for evaluating planning output, and building that infrastructure became its own project. The system started with hand-tuned examples and manual inspection. The team developed a library of LLM judges, language models used as graders, that scored specific dimensions of plan quality. This eval harness for CodeRabbit's Claude-based planning system is what later made it possible to iterate toward the right level of detail in a plan.